The last test run of a property manager's tenant-letter skill has just finished. He asks what still has to happen before he can look at the results himself.

Step 4 of the eval workflow in Anthropic's skill-creator skill (claude-plugins-official repository) covers this stretch. It begins once all runs are done and has five parts, in order:

1. Grade each run against its assertions, the pass/fail checks drafted earlier, and save `grading.json`.
2. Aggregate the results into a benchmark with `scripts.aggregate_benchmark`.
3. Do an analyst pass, reading the benchmark for patterns that the aggregate stats might hide.
4. Launch the viewer with `generate_review.py`, supplying both qualitative outputs and quantitative data.
5. Tell the user where to review: an "Outputs" tab for clicking through test cases and leaving feedback, and a "Benchmark" tab for the quantitative comparison.